**Which Ahrefs plugin tools in Claude cover brand visibility?**

Look at the Brand Radar group, whose tool names begin with `brand-radar-`. The Ahrefs plugin's Claude marketplace listing shows nine of them. Three stand alone: `brand-radar-ai-responses`, `brand-radar-cited-domains` and `brand-radar-cited-pages`. The other six come as history and overview pairs. For impressions there are `brand-radar-impressions-history` and `brand-radar-impressions-overview`. Mentions have `brand-radar-mentions-history` and `brand-radar-mentions-overview`. Share of voice, abbreviated "sov" in the tool names, has `brand-radar-sov-history` and `brand-radar-sov-overview`. The plugin as a whole is described as monitoring brand visibility across traditional search and AI platforms and measuring share of voice in LLM responses.